**Resource, Scope, Allowed API hosts and Access bundle in Claude Tag**

**Resource**, **Scope**, **Allowed API hosts** and **Access bundle** are fields in the second step of connecting an authorization server to Claude Tag. **Resource** is optional and names the API the token should be scoped to as an absolute URI, such as `https://api.example.com`. **Scope**, also optional, holds space-separated scopes. **Allowed API hosts** lists the hosts Claude may call with the returned token, and a wildcard as the leftmost label matches any subdomain. Choose or create a bundle in **Access bundle**, then click **Connect server**.